The cold-start interview of the commercial-legal plugin (anthropics/claude-for-legal) can be paused by saying "pause", "stop" or "let me come back to this". The cold-start-interview skill then has Claude write a partial configuration to `~/.claude/plugins/config/claude-for-legal/commercial-legal/CLAUDE.md`, with this comment at the top:

```
<!-- SETUP PAUSED AT: [section name] — run /commercial-legal:cold-start-interview to resume -->
```

Unanswered fields receive `[PENDING]` markers, which are distinct from `[PLACEHOLDER]` markers.